# How to lay out a repository so that `ant apply .` finds everything

Running `ant apply .` (`ant` CLI 1.30.0 or later) walks a directory and creates or updates Claude API resources from the files in it. Each file needs a kind, such as agent, environment or vault, and the layout is one way to supply it.

**1. Use the kind directories.** A file placed directly in `agents/`, `environments/`, `memory_stores/`, `deployments/` or `vaults/` takes that directory's kind. One signal outranks the directory: a top-level `type` field in the file. One signal ranks below it: a file name that starts with the kind, as in `environment_staging.md`. The first match wins.

**2. Be explicit about vaults.** The file name rule excludes them. Other tools call their secrets files `vault.yml`, so a name like `vault_staging.yaml` tells `ant apply` nothing. Move the file into `vaults/` or add the field:

```yaml
type: vault
display_name: Staging
```

Vault files need CLI 1.34.0 or later.

**3. Give custom tool definitions a subdirectory.** An agent can load tools from YAML or JSON files, each holding one tool or a list of tools. Store them in a place such as `agents/tools/` and list them in the agent's frontmatter:

```yaml
tools:
  - type: agent_toolset_20260401
  - ./tools/*.json
```

A tool file directly in `agents/` would also be read as an agent, and `ant apply` refuses to insert such a file.

**4. Leave READMEs and CI configuration where they are.** The walk skips anything that matches no rule. Naming such a file on the command line changes the outcome: Markdown is treated as an agent, while YAML or JSON is an error.